The `actor` field of a List Effective Spend Limits row takes one of two forms. It is either a user within the organization, or a scoped Admin API key acting on behalf of the organization, with type `scoped_api_key_actor` and a `scoped_api_key_id`. A user actor has null `name` and `email_address` when the account is unavailable or has been deleted, and its `deleted` flag is true only for deleted accounts. This beta Claude API endpoint supports Claude Enterprise organizations only.